A research engineer ran `cdk deploy` successfully and now wonders at what point he was supposed to enter his Anthropic API key, since no step so far involved it. With the AWS CDK stack in anthropics/riv2025-long-horizon-coding-agent-demo, the archived AWS re:Invent 2025 demo, the stack creates a secret in AWS Secrets Manager, but its value has to be set manually after deployment.

He finds the secret's ARN among the stack outputs, under the name `AnthropicApiKeySecretArn`, and writes the key into it with the AWS CLI:

```bash
aws secretsmanager put-secret-value \
  --secret-id <AnthropicApiKeySecretArn> \
  --secret-string "your-api-key-here"
```

He replaces the angle-bracket placeholder with the real ARN and the quoted text with his key. The infrastructure README lists this as the first post-deployment step, ahead of building and pushing the Docker image.